While approving a page lookup in the terminal, a frontend developer notices Claude Code print `Received 87 bytes` with nothing else on the line. She wants to know whether Claude read the page itself or delegated the work.

That line points to `web-fetch`, the built-in subagent that reads web pages and sends Claude an answer. Each Claude Code surface shows its involvement differently:

* **Terminal**: the permission prompt is titled `Fetch · from the web-fetch agent`, and the line starting with `Received` shows only a size.
* **VS Code**: the fetch appears as an **Agent** row.
* **Desktop app or claude.ai/code**: the fetch appears as a row that opens a subagent pane.

The subagent is available when she is signed in with a claude.ai account on Claude Code v2.1.287 or later. If these signs are absent on a fetch, Claude called the WebFetch tool itself.